About 20 consecutive failed deliveries from Anthropic will auto-disable a Managed Agents webhook endpoint, according to the setup guide of the Slack bridge in anthropics/claude-quickstarts. Short of that, each response outside the success range triggers a retry. To avoid needless retries and the shutoff, the handler should acknowledge an event both when it has handled it and when it has ignored it, and the acknowledgement in either case is a 2xx status.